**How much time do firms save with Solve Intelligence?**

Customers of Solve Intelligence, the patent AI company that builds on Claude, reported efficiency gains averaging around 60% across patent workflows, and some reported gains above 90%. These figures are the customers' own reports as given in Anthropic's case study, and the result for a given firm depends on the workflow and on how each team uses the platform, so the 90% figure describes some customers rather than the typical one. Firms directed the freed capacity to three places: handling a higher volume of matters, turning work around faster, and spending more time with clients.